**Q: I'm new to design systems. If I change a component in Subframe after I've made a lot of screens, will I have to fix each screen by hand?**

You won't need to. In Subframe, the design plugin listed in the Claude marketplace, the design system is a single source of truth. The design system consists of your components and the design tokens held in a theme. That arrangement has two effects. New screens are designed with those same components and tokens, and every screen updates when the components or tokens change. A change to a component or to a token in the theme therefore reaches the screens you already made.